In a Claude Managed Agents workflow (beta), "fanning out" means that the program runs many agents at the same time. A workflow is the program that an agent writes to run other agents and combine what they return. Every agent hands its result back to the program, which can give it to another agent. The agents of a workflow run also work with the same files, which live in the session's sandbox.